Some knowledge carries over to every Claude integration, and the Claude Platform quickstart tells new developers to pick it up right after their first API call. Suppose a developer has run a short Ruby script, asked Claude what to search for on renewable energy, and seen the reply print in the terminal. The recommended next move is to study how conversations that span several turns, system prompts and stop reasons work. These are the patterns of the Messages API, and "Using the Messages API" covers them.